**What `!fork` posts in the destination channel**

When `!fork` runs in Claude Tag (Claude in Slack), Claude posts a new top-level message in the channel where the new thread will live. A top-level message is one posted in the channel itself, outside any existing thread. This message does two things: it links back to the original thread, and it carries the prompt that the user typed after the command. Claude then continues the conversation in the replies under that message. The command works from public-channel threads that Claude is part of.